**Q: I assumed that asking for a ZIP gets me everything an Artifact has, including whatever people saved while using it. True?**

Not necessarily. For any Artifact other than a Claude Doc or a Claude Sheet, the Compliance API's Download Code Artifact Content endpoint (`GET /v1/compliance/apps/code/artifacts/{artifact_id}/content`) returns the latest version. If you set `multi_file_format=zip` and that version has more than one file, the response is a ZIP archive of those files.

Some Artifacts keep content outside their versions' files, such as data saved while people use them and files uploaded separately from a version. A single-file download does not include that content. A ZIP archive of the version's files includes it only if the archive's index, `files.json`, lists it, so check the index before assuming the saved data is there.